For an online event held inside a branded environment, Unreal can render the setting while the Zoom Meeting SDK supplies participant media to scene surfaces, and hosts run their sessions through a UI panel built in Unreal. The partner-built Zoom plugin for Claude, in the knowledge-work-plugins repository on GitHub, describes this arrangement in its Unreal Meeting SDK skill as Scenario 1, the virtual event experience.